**I lead the team building our AI security server, but I can't configure Inference hooks in claude.ai. Who has to do it for me?**

Someone with the Owner or Primary owner role. Configuring Inference hooks requires the `organization:manage` permission in claude.ai, and those two roles are the only ones that hold it. You can build the AI security server (the HTTPS service that returns allow or deny verdicts on governed requests) as a developer, but an Owner or the Primary owner has to handle the configuration.

Confirm your organization type too. Inference hooks are available only to Claude Enterprise organizations, so outside Claude Enterprise no role gives access to the feature.